`organization_disabled_error` and `unknown_error` are two values of `paused_reason.error.type` on a Claude Managed Agents deployment, a configured agent instance in the beta deployments API. The first says that the deployment's organization is disabled. The second is the fallback variant: an unrecognized error auto-paused the deployment, and it matches a run whose own `error.type` is `unknown_error`.

```json
"paused_reason": {
  "type": "error",
  "error": { "type": "unknown_error" }
}
```